**Dividing a Claude eval into three jobs**

An evaluation of a Claude prompt involves three separate jobs: getting Claude's answer to one prompt, grading one test case (a single sample input), and working through the entire dataset. The Claude Academy course "Building with the Claude API" gives each job its own Python function. Looping over the dataset belongs to `run_eval`, grading belongs to `run_test_case` (shown with a temporary hardcoded score), and calling Claude belongs to `run_prompt`, which relies on the course helpers `add_user_message` and `chat`.

```python
def run_eval(dataset):
    results = []
    for test_case in dataset:
        result = run_test_case(test_case)
        results.append(result)
    return results

def run_test_case(test_case):
    output = run_prompt(test_case)
    # TODO - Grading
    score = 10
    return {"output": output, "test_case": test_case, "score": score}

def run_prompt(test_case):
    prompt = f"""
Please solve the following task:

{test_case["task"]}
"""
    messages = []
    add_user_message(messages, prompt)
    output = chat(messages)
    return output
```